Players of an online trivia game get a hint within a short countdown, so the developer added one setting long ago to ask Claude for quicker replies and forgot about it. The plan is to change the model to Claude Opus 5.6 and leave everything else alone.

That setting is fast mode, which a request asks for like this:

```text
speed: "fast"
```

On Claude Opus 5.6, the setting returns an error whenever fast mode isn't available for the request, which would leave players with no hint at all. Two steps belong in the migration from Claude Opus 5.5. Before switching, the developer checks the availability of fast mode for the game's Claude Opus 5.6 requests. Then every request that asks for fast mode is located and updated to fit what is available.